**Lab exercise: build all three Claude image sources in Python**

*Task.* Using the Anthropic Python SDK on the Claude API, write one function that asks `claude-opus-5-6` to describe an image, then call it with each source type. A source is the object inside an `image` content block that supplies the picture. Place a JPEG named `vision-example.jpg` in the working directory first.

*Solution.*

```python
import anthropic

client = anthropic.Anthropic()

def describe(source):
    return client.messages.create(
        model="claude-opus-5-6",
        max_tokens=1024,
        messages=[{"role": "user", "content": [
            {"type": "image", "source": source},
            {"type": "text", "text": "Describe this image."},
        ]}],
    )

image1_data = "iVBORw0KGgoAAAANSUhEUgAAAAEAAAABCAIAAACQd1PeAAAADElEQVR4nGP4z8AAAAMBAQDJ/pLvAAAAAElFTkSuQmCC"
print(describe({"type": "base64", "media_type": "image/png", "data": image1_data}))

print(describe({"type": "url",
                "url": "https://platform.claude.com/docs/images/vision-example.jpg"}))

with open("vision-example.jpg", "rb") as f:
    file_upload = client.files.upload(file=("vision-example.jpg", f, "image/jpeg"))
print(describe({"type": "file", "file_id": file_upload.id}))
```

*Discussion.* Only the source dictionary changes between calls. The base64 form needs two fields beyond `type`: `media_type`, and `data` for the base64 string that is embedded in the request body. The URL form needs `url`, the address of an image hosted online, and sends no image bytes. The file form needs `file_id`, which comes from the `.id` attribute of the Files API upload result. In that upload, the tuple passed as `file` lists the filename, then the binary file object, then the media type.

*Check question.* Which of the three source dictionaries is valid on every platform that supports Claude vision?

*Answer.* The base64 one. Amazon Bedrock and Claude Models on Google Cloud (Google managed) offer neither URL nor file sources. Amazon Bedrock also limits each image to 5 MB, counted base64-encoded.